**A chat and a `cowork_remote` session look like the same Claude in Chrome conversation. Can my dedupe step drop one?**

I'd like a leaner Compliance API export for our Claude Enterprise org, ideally only the browser extension's conversations.

**Answer:** Keep both. A chat can continue in a remote session (a Cowork session in the cloud), and each of the two can hold content that is absent from the other, so dropping one can lose messages. Narrowing to the extension isn't possible either: neither a remote session nor a chat has a field that identifies it as a Claude in Chrome conversation. To capture them, retrieve every `cowork_remote` session from the remote session endpoints and every chat from the chat endpoints.